**`group.user_profile_id` in the Claude API token usage report**

`group.user_profile_id` names the user profile that a row's usage was attributed to, as a tagged ID beginning with `uprof_`, in responses from Get Token Usage By Dimension (`GET /v1/organizations/analytics/usage`). It is populated only when `user_profile_id` is in `group_by[]`, and it is null for usage that named no profile. This Claude API endpoint is in beta and is not available to organizations with HIPAA readiness enabled.

```bash
curl -G https://api.anthropic.com/v1/organizations/analytics/usage \
    -H 'anthropic-version: 2026-10-21' \
    -H 'anthropic-beta: analytics-usage-cost-2026-08-24' \
    -H "Authorization: Bearer $ANTHROPIC_API_KEY" \
    -d 'starting_at=2026-09-01T00:00:00Z' \
    -d 'group_by[]=user_profile_id'
```